Being reachable from application code does not make part of a library a stable interface. A .NET developer might find something public inside a Claude API client, notice that it is undocumented, use it anyway, and see it change incompatibly after a minor update. The Anthropic C# SDK permits that outcome. Its SemVer (Semantic Versioning) policy lists changes to technically public library internals, those not meant or documented for outside use, among the breaking changes that a minor version of the `Anthropic` package may include.